**Missing `expires_at` or `next_page` in a Files API response**

If file objects show no `expires_at` and listings offer no `next_page`, the request headers are worth checking. Those fields belonged to the current Files API response format on the Claude API, along with `expires_in_seconds` for uploads, `page`, and the `ids[]` list filter. After the API left beta on August 19, 2026, that format went to requests sent without the beta header. A `/v1/files` call still succeeded but got the previous format when it carried `files-api-2025-04-14`.